About 25 wallets is the point at which the selection list for a Tres Finance data collection run gets cut. Above that number, only the first 25 are displayed, and the user is told that replying with wallet names, addresses or IDs will narrow the choice. Each entry in the numbered plain-text list carries a name, a short address and a platform. This display rule comes from the tres-data-collection-commit skill, part of the TRES Finance plugin for Claude Code.